Anthropic's Commercial Terms of Service govern use of the Claude Agent SDK. They continue to apply when the SDK powers products and services that a developer makes available to their own customers and end users. There is one exception: the terms do not govern to the extent that a specific component or dependency is covered by a different license, as indicated in that component's LICENSE file.